A language-tutoring app shortens long chats by summarizing old lessons and keeping the latest exchanges word for word. Its developer counts Claude API errors by label and sees three labels, so he files three bugs.

There is probably one bug. Preserved thinking lets replayed `thinking` blocks be used only if the conversation before them is unchanged (the prefix check), and the API's diagnosis header describes a failure with a pattern word and a kind. For summary-plus-tail compaction, the word depends on how much was removed. One code path can report `tail_kept`, `compaction_summary`, or `unknown` with `kind=blocks_replaced` on different conversations.

He should identify this cause by the kind, `blocks_removed` or `blocks_replaced`, together with the attribution lines from the `prefix_diff.py` diff script. Lines like `messages[i..j] removed` or `messages[i..j] replaced by 1 message(s)` point to the summarizer whichever word the header chose.